Chunking text, creating embeddings, searching lexically with BM25 and reranking results are all lesson topics in the Claude Academy course "Claude with Google Cloud's Vertex AI". They sit beside lessons on contextual retrieval, a multi-index pipeline, and the complete RAG flow along with how to implement it. RAG stands for Retrieval Augmented Generation, and the module that gathers these topics is named "Retrieval Augmented Generation".